**`terraform plan` and outside edits to a federation rule's workspaces**

`terraform plan` catches one kind of outside edit to a federation rule and ignores the other. With the Anthropic Terraform provider, if someone disables the rule in a workspace named by an `anthropic_federation_rule_workspace`, the plan shows it and the next `terraform apply` enables the rule there again. If someone enables the rule in another workspace, a plain plan reports no changes and the rule stays enabled. While `applies_to_all_workspaces` is `true`, either edit only alters the `workspace_ids` list.